The README of Claude for Financial Advisors, Anthropic's plugin for advisors, gives three pieces of advice to anyone adapting the plugin's agents. Keep the read-only and shell rules in place. Prefer connectors, the links to third-party systems, that expose read-only tools. Do not widen any agent's tool list without first reviewing what that agent ingests. The subagents read third-party content that the README says to treat as untrusted.